A person who missed a meeting of the Model Context Protocol's Skills Over MCP Working Group can catch up by reading the published notes on GitHub. They appear in the Discussions of the modelcontextprotocol/modelcontextprotocol repository, which is a different repository from the group's modelcontextprotocol/ext-skills. The discussion category that holds them is titled "Meeting Notes — Skills Over MCP WG".